# Compatibility notes: built-in tools by version in the TypeScript Agent SDK

The TypeScript Agent SDK bundles a Claude Code binary, and the SDK version tracks it. A feature that requires a given Claude Code version needs the SDK release with the same patch number or later. These thresholds affect the built-in tools, from oldest to newest.

**Agent SDK v0.3.149.** From this release the `Workflow` tool is available. It runs a dynamic workflow, a script that directs many subagents in the background and returns a single consolidated result. Every call supplies at least one of `script`, `name` or `scriptPath`.

**Claude Code v2.1.198.** `TaskStop`, which stops a running background task or shell, accepts more in `task_id`: an agent-team teammate or a named background agent, by agent ID or name. Its `shell_id` field is deprecated in favor of `task_id`.

**Agent SDK v0.3.242.** Earlier releases sent a PDF's contents as a separate `user` message after the `Read` tool result. The contents now sit inside the `tool_result`, after a summary `text` block. The `pdf` output adds a `document` block. The `parts` output adds one block per extracted page, either an `image` or, for a page that couldn't be rendered, a `text` block naming it.

**Claude Code v2.1.277.** `TaskOutput` and `TaskOutputInput` were removed. Claude uses `Read` on a background task's output file instead. Deny rules and `disallowedTools` entries that name `TaskOutput` are ignored silently.

**Agent SDK v0.3.290.** `WebFetch` supports `offset`, the number of characters to skip from the start of the page, which Claude sets to continue through a long page.

**Agent SDK v0.3.296 (Claude Code v2.1.296).** `Read` supports `allow_large`, which lets Claude read a text file past the usual size limits when the context window has room.